Sofia tries to publish her startup's React components to claude.ai from Claude Code, and Claude offers only to build them locally. She repeats the request twice in the same session with firmer wording and gets the same offer.

Rewording won't help, because `/design-sync`, the command that publishes a React design system as a Design System artifact, is missing a requirement. Three symptoms point to this: the command says it can't publish, it offers only a local build, or it ends by saying it can't reach standalone projects.

The requirements cover the Claude Code version, telemetry and feature-flag settings, the type of session, organization settings for a first artifact on Team or Enterprise, access to an existing artifact, and size. Sofia fixes whichever one she is missing. Then she starts a new session and runs `/design-sync` again.